**Order of work for requiring customer access tokens**

Start with two tests that the Claude Console won't run for you: confirm that your secret store has a refresh token for every Linked billing customer, and confirm that requests sent with their access tokens succeed. The Console's own check stops at whether the app has `billing:attribution`, `offline_access`, and a default workspace. When both tests pass, open the app's **Client authentication** tab, find the operator service account, turn on **Disable operator-only tokenless authentication**, and confirm in the dialog box. Linked billing belongs to Claude Platform OAuth, a Beta Service.